# Troubleshooting: Deny Spend Limit Increase Request (Claude API)

These entries cover the Claude API call that denies a pending spend limit increase request, and the `spend_summary` in its response. That field holds a `SpendSummary`, a row that reports a member's effective limit and spend.

**The call returns HTTP 400.** Check whether the request has already been approved. The endpoint answers 400 when asked to deny a request whose status is `approved`. A second denial of a `denied` request is a different case, since the endpoint is idempotent there.

**The call returns HTTP 403.** Look at `error.details.error_code` in the response body. This endpoint can return the code `sandbox_egress_restricted` with status 403. The general HTTP errors that any method can return also apply, so read the code instead of assuming it.

**`period_to_date_spend` is `"0"` for an active member.** The field reads `"0"` when the spend reading is temporarily unavailable, so the value does not prove that nothing was spent.

**`period_to_date_spend` fails to parse as an integer.** Metered usage is not rounded to whole cents. The string is a non-negative decimal in the currency's minor unit (cents for USD) with up to three decimal places, such as `"12050.5"`.

**`amount` is `null`, yet the member is capped.** A `null` amount says only that no limit applies for this row's `period`. Each period resolves independently, so a different period may still cap the member.

**`auto_raise` is `null`.** The field describes the automatic raise of the limit that `spend_limit_id` identifies. It has a value only when `source` is the member's own per-user limit (type `user`) and that limit has an automatic raise.